`TUNNEL_TOKEN` is the environment variable that carries the tunnel token to `cloudflared` in the MCP tunnels quickstart for Claude Platform (research preview). The Compose file lists only its name:

```yaml
environment:
  - TUNNEL_TOKEN
```

The value is set in the shell. On macOS or Linux, run:

```bash
export TUNNEL_TOKEN='eyJ...'
```

In Windows PowerShell, run:

```powershell
$env:TUNNEL_TOKEN  = "eyJ..."
```

The token itself is copied from the tunnel's **Connection** details in the Claude Console.